At most one workspace is covered by a token that the Claude Platform `ant` CLI gets from an interactive sign-in. A developer who uses three workspaces therefore signs in three times, each time under a different profile name, and switches among them. During each sign-in the workspace is chosen in the browser, unless its ID is given up front to bypass the picker:

```bash
ant auth login --profile other-ws --workspace-id wrkspc_01...
```

The mechanism is the named profile, created by `ant auth login --profile`.